A messaging app suggests a few-word reply under each incoming message, and the suggestions feel slow. The developer had given Claude a small helper tool that it calls before writing each one.

In the Claude API, every tool call costs at least one extra round trip. For a tool that the application runs, Claude responds with a `tool_use` block, the app runs the helper, and a new request carries the `tool_result` block back before Claude continues. When the final response is trivial, that latency dominates, and the overhead can exceed the work itself. Tool use doesn't fit lightweight tasks of this kind.

The fix is to remove the helper from the request and let Claude write the suggestion directly from the message text. Tools remain the right choice where the app needs an action performed or outside data fetched.